**Is the Virtual Claude Code Workshop a one-off event? I'd like to attend, but I'm worried I've missed the date.**

No, it isn't a single event. The Virtual Claude Code Workshop is a recurring online workshop about Claude Code, Anthropic's coding tool, and Anthropic presents it together with Tenex. It is offered as multiple sessions spread over multiple dates. When you sign up, the registration form lets you choose the date and time you prefer, so you can pick whichever available session fits your schedule. Each session lasts 1.5 hours and is held virtually, with engineers from Anthropic and Tenex on the call.